**Q: My chat app on the Claude API resends the whole history every turn. How do I cache it as it grows if I want to place the cache markers myself?**

Use an explicit cache breakpoint, meaning a `cache_control` field on a content block, and put it on the final block of the final message on every turn. Claude prompt caching then stores the conversation incrementally, so the ongoing chat keeps its context without the same history being processed again and again. In a Messages API request, the last message looks like this (Python SDK):

```python
{
    "role": "user",
    "content": [
        {"type": "text", "text": "Good to know."},
        {
            "type": "text",
            "text": "Tell me more about Mars.",
            "cache_control": {"type": "ephemeral"},
        },
    ],
}
```

When the next user message arrives, its last block gets the marker.